**Lazy retrieval of skill files in SEP-2640**

Lazy retrieval is mandatory for hosts under SEP-2640, the MCP Skills Extension proposal created 2026-04-23 (status Final). Hosts MUST NOT fetch a skill's files ahead of need, and the ban covers three moments: on connection, on listing, and at approval. The `SKILL.md` is fetched when the skill is loaded, and a supporting file is fetched when it is read. The rule keeps the load on a server proportional to actual use instead of to the size of its skill catalog.